`serviceAccountName` in an Azure Kubernetes Service (AKS) pod spec must point to a ServiceAccount annotated with `azure.workload.identity/client-id` when the pod uses Entra Workload Identity for the Claude API. The pod also needs the label `azure.workload.identity/use: "true"`. With both in place, the `azure-workload-identity` webhook injects `AZURE_FEDERATED_TOKEN_FILE`, `AZURE_CLIENT_ID` (taken from the annotation) and `AZURE_TENANT_ID`.

```yaml
apiVersion: v1
kind: ServiceAccount
metadata:
  name: claude-inference
  namespace: inference
  annotations:
    azure.workload.identity/client-id: <IDENTITY_CLIENT_ID>
---
apiVersion: v1
kind: Pod
metadata:
  name: inference-worker
  namespace: inference
  labels:
    azure.workload.identity/use: "true"
spec:
  serviceAccountName: claude-inference
  containers:
    - name: app
      image: your-registry/inference-worker:latest
```